**Replacing a wiki page of plugin links**

An engineering manager at a game studio keeps a wiki page that lists the plugin collections her team likes. People forget that the page exists, and she would prefer that the collections show up inside the app.

Her studio uses Claude Desktop on 3P, the third-party deployment set up through managed configuration. The key `allowedPluginMarketplaces`, labeled "Plugin marketplaces" in the app, does this job. It is an array of objects, available since version 1.17377.1. Each object points to a Git repository or a hosted `marketplace.json` file, and each one is shown as a plugin marketplace on Claude Desktop's Plugins page.

```json
{
  "allowedPluginMarketplaces": [
    { "source": "github", "repo": "example-studio/claude-plugins" }
  ]
}
```

The key can be set in an MDM profile or the local configuration file, or returned from a bootstrap server.